A backend developer at an insurer is asked to give each employee a personal list of connected tools in the Claude Office add-in. He tried storing the list as a user attribute and found that those attributes hold only flat strings.

What he needs is a bootstrap endpoint, as described by the claude-for-msft-365-install plugin in Anthropic's anthropics/financial-services repository. It is an HTTPS GET handler that the admin hosts. At startup the add-in calls it with the user's Entra token, which is sent when the manifest has `entra_sso=1`. The handler returns JSON for that user, and the response overrides the manifest params and the extension attrs (the per-user string attributes) for that user.

Because the response is JSON, it can push structured config such as `mcp_servers` and `skills`, which flat string attributes can't carry. He writes the handler and sets its address as `bootstrap_url`.